For an astronomy club's observation planner, a developer assumes that a mentor model must be strictly stronger than the agent it guides. Her agent runs on `claude-opus-4-8`, and she wonders whether the same model can mentor it.

It can. Claude Managed Agents (beta) calls the mentor an advisor, and models of equal capability may pair, so that agent accepts `"advisor": {"type": "enabled", "model": "claude-opus-4-8"}` in its `multiagent` block.

The pairing is validated when the agent is saved, against two conditions:

1. The advisor model meets a minimum capability bar.
2. The agent's own model is not more capable than its advisor.

Breaking either one returns a 400. If she later moves the agent to `claude-opus-5-6` and keeps `claude-opus-4-8` advising, the save fails. The valid pairs mirror the executor-advisor table of the Messages API advisor tool, where the executor is the model doing the work.